# Test plan: converting a single async call to an ordinary call

**Under test.** The function rewrites one async tool call in a Claude Messages API conversation so that it has exactly one final result. When an error's fix names a single call, only that call needs converting. In this plan, a running result is a `tool_result` with `status: "running"`, and a late result is one that follows an earlier result of the same call.

| Case | Input | Expected outcome |
|---|---|---|
| 1 | The call is still running | The call is ended first: the caller waits for its final result or ends it directly |
| 2 | The first result says the job is in progress | It is replaced by one final result with the output that Claude should keep and no text about running |
| 3 | The call has two late results | Both are gone from `messages` |
| 4 | A late result was the only content of a `user` message | That message is dropped |
| 5 | A late result shared its message with other content | The message stays, without the late result |
| 6 | After the removals, `messages` end with a response from Claude | A `user` message is added after it |
| 7 | A second async call isn't named by the fix | Its results are untouched |

**Message threads.** On a thread, the function works on the application's own copy of the conversation. The test checks that the edited copy is replayed in a new create request.

**Expected side effects.** The prompt cache is invalid from the earliest message that the function changed, so lost cache hits past that point aren't a defect. Add one fixture whose responses contain thinking blocks, because the edits can fail the prefix check there.